**Do the beta and version headers for vault retrieval change per cloud?**

*We call the Claude API directly today, but we may also run on AWS or Google Cloud. I'd expect each platform to want its own beta flag for fetching a Managed Agents vault. True?*

The examples use the same pair everywhere. For Retrieve a Vault (`GET /v1/vaults/{vault_id}`, beta), Anthropic's curl requests for the direct Claude API, Claude Platform on AWS and Google Cloud (Anthropic managed) all include:

```bash
-H 'anthropic-version: 2026-10-21' \
-H 'anthropic-beta: managed-agents-2026-04-01'
```

What varies is the URL and the authentication. The direct API uses a bearer API key, AWS uses SigV4 request signing, and Google Cloud uses a bearer token printed by `gcloud`. The workspace ID travels in a header on AWS and in the URL on Google Cloud.